Kofi's platform team runs Claude Code through Amazon Bedrock. An internal tool server offers skills, but developers cannot see them, so Kofi has been copying the skill text by hand into each repository.

Claude Code 2.1.347 (December 14, 2026) added skills from MCP servers on Bedrock, Vertex, Foundry and other clouds. MCP is the open standard through which servers like Kofi's connect to Claude Code. The feature was released in beta, and on these clouds it depends on an administrator: someone must set `disableDirectMcpSkills` to `false` in managed settings, the settings that admins control.

One limit affects Kofi's automation. These skills are not available in `claude -p`, so his scripted runs that use that flag do not get them even after the admin changes the setting. He can drop the copies only where developers work outside `claude -p`.